Before letting his team connect Claude to their planning workspace, a cautious IT administrator asks what it could remove. Adding items worries him less than losing them. The workspace is in Shortcut, and the connection would be the Shortcut plugin from the Claude marketplace.

The plugin's listing names the tools that Claude can call, and three of them delete something: `delete_epic`, `delete_iteration` and `delete_workspace_token`. By their names, they remove an epic, an iteration and a workspace token. The other listed tools begin with `create_` or `get_`. The listing also states that Claude works with the user's own Shortcut account and permissions, so it changes only what that user can. The administrator can review those three names alongside each team member's permissions when he decides.